**Setting the starting availability of GitHub-synced plugins**

When a plugin marketplace from github.com is first added to a claude.ai organization, its plugins begin with an availability that the Owner selects during setup. That choice is made while adding the repository from the **Plugins & skills** or **Plugins** page of **Organization settings**, after the repository has been picked and **Sync automatically** checked. The control for it is labeled **Default access**.